**A credential expires in the middle of a long session**

Game developer Felix keeps Claude Code open all afternoon against a studio asset server whose tokens last only minutes. He plans to reconnect by hand whenever a token runs out.

He can drop that plan if the server has a `headersHelper`, a command that generates headers for a Model Context Protocol (MCP) server at connection time. When a tool call returns `401 Unauthorized` or `403 Forbidden`, Claude Code automatically does three things:

1. It re-runs the helper, subject to the trust rule for project and local-scope servers.
2. It reconnects with the fresh headers.
3. It retries the call once.

Claude Code marks the server as needing authentication in `/mcp` only if that retry also fails. Because there is a single retry, Felix makes sure his script returns a working token when it is run again.